**`compile_policies`: arguments and return values**

`compile_policies`, a Python function in the Claude Cookbook guide "Content policy enforcement with Claude", takes the policy text, the extraction schema and the context schema, and returns two values:

```python
compiled, attempts = compile_policies(policies, schema, context_schema)
```

`compiled` is the ruleset. It holds `rules`, `derived_fields` (model-judged fields the compiler needed) and `uncompilable` (clauses that could not be turned into rules). `attempts` describes the repair loop, and each of its entries records a `round` and the `problems` found in that round.